**Reusing a schema that already exists**

A logistics team keeps its shipment format as a JSON schema shared by several services. Tomás, who writes their Ruby service, wants Claude's answers in that format and wonders whether he must rewrite the schema as Ruby classes first.

He does not have to. Structured outputs, the feature that constrains Claude's response to a JSON schema, are configured in the Anthropic Ruby SDK with the `output_config` parameter, and that parameter accepts two forms:

```ruby
# Form 1: a class that inherits from Anthropic::BaseModel
output_config: {format: Shipment}

# Form 2: a raw JSON schema
output_config: {format: {type: :json_schema, schema: shipment_schema}}
```

Tomás picks the second form, with `shipment_schema` holding the team's existing schema and `type` set to `:json_schema`. A colleague starting a new feature with no schema yet can write a `BaseModel` class and pass it directly, as in the first form.